Deepak manages developer laptops at a logistics company, where Claude Code requests pass through a company-run relay to the model provider. He is building a lockdown checklist, and two rows are still empty: stopping sessions that run in the cloud, and keeping Anthropic credentials away from programs that Claude Code launches.

His relay is an LLM gateway, so these sessions aren't eligible for the HIPAA configuration. Keys in the managed settings file, the file administrators push to machines, can restrict features, but both of his rows are gaps:

- **Cloud sessions**: no managed key turns them off. The admin console controls are the place to look.
- **Anthropic credentials in child processes**: the HIPAA configuration removes them from the processes Claude Code starts, and no settings key does only that.

These two cases are examples of what the keys miss, so Deepak shouldn't treat them as a complete list.